**Catching up after some leave. What landed for MCP on Claude Platform on May 19, 2026?**

Two additions dealt with reaching and configuring MCP servers. MCP tunnels became available as a research preview, making it possible to connect to MCP servers that sit inside your private network. Keep the research preview status in mind when planning around it.

The other addition was specific to Claude Managed Agents: you could update the agent's MCP server and tool configurations associated with an active session, so the change could be made while that session was still underway. In short, MCP tunnels addressed where a server could live, and the session update addressed when its configuration could change.